On some mornings a sales operations lead opens Claude in Excel and the company's skills are gone, although they were there yesterday. Her IT team finds that their configuration service is slow to answer at that hour.

The company runs Claude for M365 on a third-party platform, and the slow service is its bootstrap endpoint, which supplies admin-provisioned skills. Each bootstrap call gets 10 seconds in total. That time covers obtaining the user's Microsoft Entra token, when the add-in uses one, as well as receiving the response. One call is exempt: the one made while the add-in sets up a new connection, for example at first use or after a sign-out.

When the add-in loads with an existing connection and the call exceeds 10 seconds, it has no admin-provisioned skills until a later bootstrap call succeeds. IT needs the token step and response to finish inside that window.